**The secret is gone after a page reload**

Halfway through submitting a Claude connector for his recipe-planning app, Tomás refreshed the browser and had to type his OAuth client secret a second time. He wondered whether something was broken.

This is how the Claude developer portal handles Anthropic-held client credentials, where the developer creates an OAuth client and Anthropic holds its secret. The portal stores the secret when Tomás submits, so a reload before submitting means entering it again. After submission, the portal doesn't show the secret again.

Once the listing is published, Claude uses his client for new connections, with exceptions. For example, a client that an admin in the user's organization entered for the server's URL comes first, and Enterprise Managed Auth sign-ins, which connect an organization's users without a consent screen, don't use his client.